**Q: Why does Claude Code warn me when I change models halfway through a conversation?**

The warning is about caching. When you switch models mid-conversation, the next response re-reads the full conversation history uncached. Claude Code 2.1.108 improved the `/model` command so that it warns you about this before the switch happens. That release also added a related notice at launch: if prompt caching has been disabled through one of the `DISABLE_PROMPT_CACHING*` environment variables, Claude Code shows a warning at startup. The asterisk stands for the family of variables whose names begin with `DISABLE_PROMPT_CACHING`.